"AI Fluency for small businesses" on Claude Academy recommends that learners have an AI chat tool available so they can practice hands-on. The examples in the course use Claude.ai. Claude.ai is not required, however, since any chatbot will work for the practice that accompanies the lessons.